A portfolio director has marked parts of her background notes as confidential and asks what the web-searching parts of a trial forecast will see. Anthropic's Clinical Trial Forecast skill addresses this in its forecast_scope.md prompt, which has Claude write the configuration file project.json. Every field in that file except `notes` reaches the steps that search the web, so Claude is told to keep anything the background marks as confidential out of those fields.

The web-enabled researchers never see question.md (her verbatim request) or the background file. They work from `public_thesis`, a field that restates the request for them: the trial, what is being forecast, and any guidance on where to look. Confidential background is left out of `public_thesis` too. Only `notes`, Claude's short paragraph on how it read the request, stays out of the web-searching steps.